**I translated my API request body into HCL and kept `type = "auto"` for the permission policy. Is that how the Anthropic Terraform provider expects it?**

No. The Anthropic Terraform provider (`anthropics/anthropic`, in beta) makes the type name a map key. Where the Claude API takes `{"type": "auto"}`, the provider takes `{ auto = {} }`. The `configs` entries of an agent toolset follow a similar pattern, each keyed by the name of the tool it adjusts. This entry belongs in the `tools` list of a Managed Agents `anthropic_beta_agent`:

```hcl
{
  agent_toolset_20260401 = {
    default_config = { permission_policy = { auto = {} } }
    configs        = [{ web_fetch = { enabled = false } }]
  }
}
```

Because the shapes can differ, take arguments from each resource's Terraform Registry page instead of copying API request bodies.